**The `executable` option in the Claude Agent SDK (TypeScript)**

`executable` is the `query()` option that specifies the Node.js binary the Claude Agent SDK uses when it spawns the Claude Code CLI process as a subprocess. If the option is not set, it defaults to `"node"`. To use the runtime that is currently running the program, the value `process.execPath` can be passed instead.

```typescript
const q = query({
  prompt: 'Your prompt here',
  options: { executable: process.execPath }
});
```